**Every comment appears under one account**

At a design agency, comments that Claude posts to GitHub issues all show the same author, whoever asked for them. The administrator had set up the remote GitHub connector for Claude Desktop on third-party inference with a single personal access token for everyone. When users share one token, every session acts as that one identity.

The fix is in the `headersHelper` executable, the program named in the connector's `managedMcpServers` entry that supplies request headers. It should fetch a per-user fine-grained token from the agency's secrets manager and print this to stdout, with the real token in place of `GITHUB_PAT`:

```json
{"Authorization": "Bearer GITHUB_PAT"}
```

The administrator should not move the token into the entry's `headers` object as a shortcut, because that object is meant for values that aren't secret.